**Q: Won't adding a retrieval step just make my Claude support bot slower and pricier? It's one more moving part.**

For systems with extensive context requirements, the results point the other way. Implementing Retrieval Augmented Generation (RAG) for customer support use cases has been shown to increase accuracy, reduce response times and reduce API costs in such systems. RAG retrieves the information relevant to the current query, so each prompt to Claude no longer includes all possible context.

Keep the condition in mind: those three gains are stated for systems with extensive context requirements, where putting everything in the prompt can mean high costs, slower responses and context window limits. Anthropic's [RAG recipe](https://platform.claude.com/cookbook/capabilities-retrieval-augmented-generation-guide) offers a worked example.